**Choosing tasks for screening Claude configurations**

Before the full eval is spent on combinations of Claude model, effort level and thinking setting, a portion of the tasks screens out clear losers. That portion is drawn as a stratified sample, holds enough tasks to support whichever latency percentile is being measured, and retains the most difficult cases. Running the candidates over it is the quick first pass of a measured latency search on the Claude API.